Writing the help page for a pub-quiz question generator, a developer types, "Your conversation disappears when the quiz is finished." He assumed that the platform discards each run once the agent stops, and he never wrote any cleanup code.

Claude Managed Agents (beta) doesn't work that way. Its sessions are stateful resources, and their transcripts persist until you delete them. For the help page to be true, his application has to delete each session's transcript itself.

Zero data retention (ZDR) doesn't close the gap, because Managed Agents is not eligible for it. There is one exception: self-hosted Managed Agents under Legacy ZDR. Self-hosted Managed Agents means running the whole service on your own infrastructure. It differs from a self-hosted sandbox, which moves tool execution to your machines and doesn't change how long conversation history is kept.